A developer at a code review service is onboarding business customers to Anthropic's safeguards program. All of the service's Claude traffic runs on Claude Models on Google Cloud (Anthropic managed), and the onboarding checklist calls for a list from Anthropic that she hasn't managed to find.

That file is the eligibility list, used when onboarding customers to Enterprise Frontier Safeguards (EFS). A company offering EFS on Claude Models on Google Cloud (Anthropic managed) or on Claude Platform on AWS has two ways to get it.

The first is an API download from a Claude Platform organization. That organization must meet two conditions: it is approved to offer EFS, and it has accepted the EFS terms. The second is to have the Anthropic account team send the file. If her company has no Claude Platform organization meeting both conditions, she can ask the account team for the eligibility list.